**We're putting an internal LLM router between our product teams and the Claude API. It tidies request bodies a little before forwarding. Any reason not to?**

Preserved thinking is the reason. When a `thinking` block is sent back, the API checks that the conversation before it is unchanged. A rewrite by your router counts as an edit to that history, and the product teams can't see it or fix it, because their own request looked right when it left their code. The same applies to any library, proxy or gateway.

Three things need to cross your layer intact. Forward the caller's `anthropic-beta` values unchanged, forward `thinking.block_binding` unchanged, and return the response's `input_transformations` field, which reports dropped blocks, to the caller.